**Q: How do I tell an MCP server "I got this webhook, I don't want it, stop resending"? I've avoided `410` since I thought it would kill the whole subscription.**

`410 Gone` is the right response, and the subscription survives it. Under SEP-3415, the MCP Events Extension (created 2026-10-05, Final), a receiver that intentionally rejects a delivery and doesn't want it retried responds with `410 Gone`. Typical reasons are that the receiver recognizes the event as stale or has already processed it.

The server MUST treat `410` as a non-retryable failure for that one delivery, as it does `413`, without affecting the subscription itself. This matters because the server otherwise retries non-`2xx` responses with exponential backoff. To actually end a webhook subscription, the client calls `events/unsubscribe`.